**"Yes" and "Yes (qualified)" side by side**

"Yes" and "Yes (qualified)" are the two positive ratings in the Claude API feature eligibility tables. A plain "Yes" means full eligibility under the arrangement. For legacy zero data retention (Legacy ZDR) it carries one condition: with a Covered Model, such as Claude Opus 5.6, it holds only if the organization qualifies to use that model under Legacy ZDR. Covered Models are those that otherwise require 30-day retention. "Yes (qualified)" means prompts and outputs aren't stored, although a bounded technical artifact is retained briefly so the feature functions. The Details column names that artifact.